A finance dashboard that tracks Claude usage and cost needs a reporting API that the organization can actually call. For a Claude Console (Claude Platform) organization, the reports come through the Usage and Cost Analytics API. A Claude Enterprise (claude.ai) organization can draw on that same API and has a second option as well, the Claude Enterprise Analytics API.